No authentication is needed to call the sample `hello-mcp` server that the MCP tunnels quickstart runs behind a tunnel on Claude Platform, where tunnels are in research preview. This matters when the server is added to an agent during session creation in the Claude Console. Its card may still display a label, and for this sample server that label can be left alone, whether it reads **Connect** or **Needs vault**.